Lena, a structural engineer on a paid Claude plan, starts a spoken chat on her walk to site with a light question about her day. Ten minutes later she is deep in a difficult trade-off between two design approaches. Her habit has been to end the chat and restart in text, believing spoken conversations were limited to the quick model.

On paid plans, Claude's voice mode can run on Opus and Sonnet, the more capable Claude models, in addition to the quicker Haiku model. The model Lena normally uses for text chat carries over to voice mode as the default.

She has no need to start over when the topic gets harder. The model picker lets her switch models in the middle of the voice conversation. Choosing the model in voice mode is a paid-plan setting.